When a `compaction` block goes back to the Claude Messages API, three of its fields can cause a rejection with status 400. A `signature` that fails verification gives `compaction_signature_invalid`. Text in `content` that no longer matches what the signature recorded, for example after a client edits it, gives `compaction_content_mismatch`. A `tool_changes` value other than the one that came back with the block gives `compaction_tool_changes_mismatch`.